`created_at`, the RFC 3339 timestamp string on an Anthropic Compliance API Security posture activity, fills two attributes in the Open Cybersecurity Schema Framework (OCSF) 1.6.0 mapping. For `time`, convert it to milliseconds since the Unix epoch and truncate to a whole number. For `metadata.original_time`, copy the string unchanged. A third attribute, `metadata.logged_time`, comes from no activity field: it is the time you stored the activity (`stored_at`), also in epoch milliseconds.

```json
{
  "time": 1794495872517,
  "metadata": {
    "original_time": "2026-11-12T15:04:32.517208Z",
    "logged_time": 1794495910000
  }
}
```